An engineering lead at an insurance company is dividing up a project. Agents should be able to ask Claude questions about a large set of policy documents, with only the pertinent passages sent along each time. She wants to break the work into clear parts before assigning it.

The system she describes is Retrieval Augmented Generation (RAG), which has three key components:

1. Document preprocessing and chunking, where the documents are broken into smaller pieces called chunks.
2. A search mechanism that finds the chunks relevant to a question.
3. Intelligent selection of which chunks to include in prompts to Claude.

These map onto her plan directly. One task prepares and splits the policy documents, a second builds the search over the resulting chunks, and a third decides which of the found chunks are placed in the prompt with the agent's question.